Claude Cowork's two-gate model governs connectors (MCPs), the links that determine which systems the agent can reach. An admin enables each connector org-wide, and each user then individually authorizes their own account. There is also a per-role connector control: enabling a connector makes it available to everyone in that role, and groups from the identity provider (IdP) can be assigned to roles. Anthropic Deputy CISO Jason Clinton notes that the admin decision about which connectors to turn on is also the decision about which data the agent can reach.